Claude Models on Google Cloud (Google managed) and Amazon Bedrock are operated by partners, and Anthropic's HIPAA readiness for protected health information (PHI) does not cover them. Their own compliance documentation is the place to look. The Google managed offering is distinct from Claude Models on Google Cloud (Anthropic managed), where HIPAA readiness applies to supported eligible features. Third-party integrations are excluded too, meaning data processed by external tools or services connected to your application.